A user who wants Claude Code to read Mail, Calendar, Teams, OneDrive, files and Office documents on a Mac or Windows PC can find a plugin for that purpose in the Claude marketplace. Its skills reach this material through a connector named LMCP, and the LMCP app is required for the plugin. Both the plugin and the connector come under the name Colibird.